**Q: Session-level grouping is too coarse for us. One thing a user types can fan out into lots of API calls and subagents. Can I tie those back to the original ask?**

Use `x-claude-code-prompt-id`, a gateway hint header that requires Claude Code v2.1.283 or later. Its value is a random UUID identifying the user prompt a request serves. Requests serving one prompt share the value, including the turns of subagents that prompt started, so your LLM gateway can group a session's requests by prompt. Requests not attributed to a prompt omit the header, so handle its absence. Hint headers are sent by default only on direct Anthropic API connections; elsewhere, including a custom base URL, set `CLAUDE_CODE_GATEWAY_HINT_HEADERS=1`.